Choosing an API for an agent that reasons after each tool result is simple on both Microsoft Foundry variants and on Google-managed Claude on Google Cloud, since a single API is listed there. Whether the platform is Claude Models on Google Cloud (Google managed), Microsoft Foundry (hosted on Anthropic) or Microsoft Foundry (hosted on Azure), support for interleaved thinking appears under the Messages API and under no other API, Managed Agents included.